Build engineer Anika tracks the accounts set up for her automated pipelines in a text file that nobody updates. She wants a small Python tool that adds one when a pipeline launches, edits it as things change and retires it when the pipeline is shut down.

The Anthropic Python SDK manages service accounts through the beta resource `client.beta.organization.service_accounts`, based at /v1/organizations/service_accounts:

```python
accounts = client.beta.organization.service_accounts
account = accounts.create(**params)
account = accounts.retrieve(service_account_id)
account = accounts.update(service_account_id, **params)
page = accounts.list(**params)
account = accounts.archive(service_account_id)
```

Updates are sent as POST requests. `list` returns `SyncPageCursor[BetaServiceAccount]`, and every other method returns a `BetaServiceAccount`. For the shutdown step, Anika calls `archive`, which is POST /v1/organizations/service_accounts/{service_account_id}/archive, because this resource has no delete method.